During a tidy-up, Gareth notices two problems with a credential Claude uses in Slack. It carries an unhelpful name, and the host he entered has a typo. He considers deleting it and asking the service owner for the secret again.

Claude Tag lets an admin change a credential's name or hosts after saving. Gareth opens the connector's page, finds the credential's row in the **Access from** table, opens the **⋮** menu on that row, and selects **Edit**. The **Edit connection** dialog appears.

One label differs from what he saw during setup. The connect form calls the list of hosts a credential may be sent to **Allowed websites**, but where the **Edit connection** dialog lets him change the hosts, the field is labeled **Allowed hosts**. He renames the credential and, where that field is offered, corrects the host.